**Q: How do I set up automatic renewal of the gateway token our launcher gives Claude Code? macOS, Claude Desktop on 3P.**

You need Claude Desktop 18.35363.0 or later and a gateway address that uses HTTPS. There are three steps.

First, export this variable in the corporate launcher, the program that starts Claude Code for Code sessions:

```sh
export CLAUDE_CODE_LAUNCHER_RUNS_API_KEY_HELPER=1
```

Second, open the device's Claude Code managed settings and set `apiKeyHelper` to the full path of a command. That command has to output a fresh token with no other text, and it must never prompt.

Third, lock down permissions. Root must be the only account able to change the command's file, the settings file, and the folders containing each of them.